**Two ways to get EDGAR analyst agents running on Archil**

One route to running SEC filing analysts in Archil sandboxes is to ask for guided help from the demo directory:

```sh
cd managed-agents/self-hosted-sandboxes/archil
claude "help me set up and run this Archil EDGAR demo"
```

The other route is manual. Run `pip install -r requirements.txt`, `ant apply .` and `cp .env.example .env`. Set `ARCHIL_API_KEY`, `ARCHIL_REGION`, `ARCHIL_DISK`, `ARCHIL_MOUNT_TOKEN`, `SEC_USER_AGENT` and `ANTHROPIC_ENVIRONMENT_KEY`, the last taken from Console -> Environments -> Keys. Load them with `set -a; . ./.env; set +a`, then finish with `python seed.py` and `./start.sh`. Both routes set up the Archil EDGAR demo from anthropics/claude-quickstarts.